**Timeline of a Zoom Video SDK Session in React Native**

This timeline follows one session from setup to teardown, using the preflight runbook for Video SDK React Native in the partner-built Zoom plugin for Claude (anthropics/knowledge-work-plugins repository).

**Setup.** The app first initializes the SDK client or context and registers its event listeners.

**Token.** Next, the session token is generated or fetched from the backend.

**Join.** With the token in hand, the app joins the session and establishes its media streams.

**Active session.** Participant, media and control events are handled for as long as the session runs. The runbook sets three rules for event and state handling. Participant state is keyed by user/session IDs. Subscribe and unsubscribe transitions are reconciled for video, audio and share streams. Reconnect events and device-change events count as first-class state transitions.

**Exit.** The app leaves or ends the session and releases its helper and client resources. It also removes its listeners, which avoids duplicate callbacks on rejoin.

**Later deployments.** SDK version compatibility is re-checked before any deployment update.

Three quick probes from the runbook line up with stages of this timeline. The first covers the token and join stages: token issuance and the join flow should succeed once, end-to-end. The second covers media: audio and video publish-subscribe operations should complete with the expected callbacks. The third covers the exit: leaving and rejoining should work without leaked listener or stream state.